A learner in Claude Academy who has a question about the current topic, and wants an answer drawn from Academy lessons along with links to courses, tutorials, and use cases, should use Ask Claude. Someone who is unsure what to study next and wants suggestions should choose Chat with Claude instead. In a Team or Enterprise organization, neither feature works unless Claude in Academy is enabled and the signed-in user holds an eligible seat.